While reviewing a junior colleague's pull request, Daniel notices that the desktop app stores the Zoom credential in its own code and signs tokens locally. He wants a clear rule to cite in his comment. The security baseline in the Meeting SDK Electron setup guide, from the Zoom plugin in Anthropic's knowledge-work-plugins repository, states it briefly: "Keep SDK secret off client."

The same guide shows where the signing goes instead. It lists a backend endpoint for SDK JWT (JSON Web Token) signing among the prerequisites, and the third step of its setup checklist is to implement a secure backend endpoint for JWT generation. Daniel's review can therefore ask for two changes: remove the SDK secret from the Electron client, and move token generation and signing to a secure endpoint on the backend.